Because the product covers more than dashboards, Anthropic dropped the name Claude Dashboards when it reached general availability. A Claude changelog entry announced both pieces of news together: the move to general availability and the rename. Anyone looking for what was once Claude Dashboards will now find it called Claude Data.